# Where the self-hosted Agent Proxy gets a secret's value

Claude Code's self-hosted Agent Proxy can hold credential values on its own side. A credential saved on claude.ai then contains only a secret reference, `secret:<id>`, and the id points to an entry in the proxy's YAML secrets file. Each entry's `material` field tells the proxy where to find the value:

| `material` form | Where the value lives | When a change applies |
|---|---|---|
| `file:<path>` | A file | Read on every request, so no restart is needed |
| `env:<NAME>` | An environment variable | Read at start, so restart the proxy |
| `aws-secretsmanager:<arn-or-name>` | AWS Secrets Manager, on AWS | Within 5 minutes |
| `gcp-secretmanager:projects/<project>/secrets/<secret>/versions/<version>` | Secret Manager, on Google Cloud | Within 5 minutes |

Don't write `inline:`. That form places the secret in the secrets file itself.

The two cloud managers are the only ones the proxy reads directly. It reuses each value it fetches from them for 5 minutes, so a rotated, revoked or disabled value can still be sent during that time. Any other secret manager needs a root script that copies each secret into a file.

On a VM, secret values don't belong in the systemd unit's `Environment=` lines. Choose `file:` material, or an `EnvironmentFile=` that root owns with mode 600. Because systemd can alter values with backslashes or quotes in that file, `env:` suits simple tokens only.

The secrets file and the values fail in different ways. The proxy loads the file once, at start, and won't start when the file doesn't parse. A bad value affects only the requests that need it: when a value can't be read, is empty, or contains control characters, each such request is refused with HTTP 502.